Structured outputs, the Claude Platform feature that covers both JSON outputs and strict tool use (`strict: true` on a tool), do not work identically on every Claude model. An earlier group of models has its own behavior: Claude Mythos Preview and every model whose version number is 5.5 or lower, for instance Claude Haiku 5.5 and Claude Fable 5.2. For that group, the differences from later models fall into four areas: responses, schema rules, complexity limits and schema caching.